A technical writer fetched a long installation guide from his company's search index and got only the opening paragraphs. His script had read the first item of a list, on the assumption that it held the whole text.

In a response from Glean's `POST /rest/api/v1/getdocuments`, the field `content.fullTextList` holds the document's plain text in reading order, split into segments. The enterprise-search skill's API reference in Anthropic's anthropics/claude-tag-plugins repository describes the segments as sections or chunks whose boundaries are backend-specific. He cannot assume that one item equals one chapter.

```json
"content": {"fullTextList": ["...", "..."]}
```

The full text comes from concatenating the segments. For the document with ID `12345`, this joins them with newlines:

```bash
jq -r '.documents["12345"].content.fullTextList | join("\n")'
```

On real Glean, the request must set `includeFields` to `["DOCUMENT_CONTENT"]`, or content is omitted.